To find out whether a Claude Code problem you're seeing is already a known issue, look in the `anthropics/claude-code` repository on GitHub (https://github.com/anthropics/claude-code). If your question is about features or capabilities, Claude itself is a resource, and you can put the question to it directly. Both are ways to get more help once the standard troubleshooting fixes have not matched your situation.